**Q: How many different things can the computer tool do in the Claude Messages API? I want my handler to cover every case.**

Seventeen. The Claude Messages API reference (`/v1/messages`) defines `ComputerToolUseBlock` as a union of 17 tool-use block types, with one type per computer action. Grouped by purpose, the action names are:

- Keyboard: `key`, `hold_key`, `type`
- Cursor: `cursor_position`, `mouse_move`
- Button press, release and drag: `left_mouse_down`, `left_mouse_up`, `left_click_drag`
- Clicks: `left_click`, `right_click`, `middle_click`, `double_click`, `triple_click`
- Scrolling and pausing: `scroll`, `wait`
- Screen capture: `screenshot`, `zoom`

Each action has its own block type, such as `ComputerHoldKeyToolUseBlock` for `hold_key` or `ComputerZoomToolUseBlock` for `zoom`. A handler that branches on all 17 names covers the whole union.